If you work in a Claude Code terminal or VS Code session and don't want skills downloaded from your claude.ai account to execute their `!` commands, you need to change a setting, because otherwise those commands can run subject to the normal permission checks. Be aware that the same switch also halts the `!` commands in skills you wrote yourself and in plugins. The setting to turn on is `disableSkillShellExecution`.